**`store.readiness_grace_seconds` in Claude apps gateway**

`store.readiness_grace_seconds` is a field in the `store` block of `gateway.yaml`, the block that configures the gateway's Postgres store. Setting it lets Claude apps gateway keep passing its readiness probe while Cloud SQL fails over. The Google Cloud example shows a value of `300` but leaves the line commented out:

```yaml
store:
  postgres_url: ${GATEWAY_POSTGRES_URL}
  # readiness_grace_seconds: 300
```